**How Workload Identity Federation turns a platform token into Claude API access**

Workload Identity Federation (WIF) lets a workload call the Claude API with short-lived tokens in place of a static API key. The flow has three stages.

First, the workload gets a signed JSON Web Token (JWT) from its own identity provider. On most platforms this token is already within reach, through a Kubernetes projected service-account token, the Google Cloud metadata server, the Azure Instance Metadata Service (IMDS) or the GitHub Actions OIDC endpoint. Inside the JWT, the `iss` claim names the provider, while `sub` and other claims single out the workload.

Second, the Anthropic SDK trades that JWT for an Anthropic access token. It sends the JWT to `POST /v1/oauth/token` under the `jwt-bearer` grant defined in RFC 7523. Anthropic checks the JWT against the issuer's JWKS (its set of public keys) and against the match conditions of a federation rule, the resource that maps matching JWTs to a service account. A service account is a named, non-human identity in the Anthropic organization. A successful check yields a short-lived `sk-ant-oat01-...` token that acts on behalf of the rule's target service account, delivered in a response that follows RFC 6749 §5.1.

Third, the SDK attaches this token to every request and repeats the exchange before the token expires. Application code builds the client without an API key and makes its calls as usual.

Short lifetimes reduce the damage a leaked token can do, but federation alone is not a complete security solution. Its strength is capped by that of the upstream provider that signs the JWT. For defense in depth, combine WIF with controls the provider already supports: workload identity binding, conditional access and audit logging.